Whenever Jun needs a piece of content checked or a report assembled, he types out the same long checklist for Claude. His teammates have checklists of their own, all slightly different.

A brand review or a performance report follows the same steps each time, and in Claude a skill is those steps written down. Jun doesn't have to author each one, because the Marketing plugin adds a set of marketing skills at once. After he adds the plugin, he can use its skills in any chat by typing `/` and the skill's name, for example:

```text
/brand-review
```

If the built-in steps differ from how his team works, he can customize the plugin so that its skills follow the team's process.